**Remote workers: can I bootstrap with the loopback address anyway?**

*Our self-hosted Claude Managed Agents quickstart stack runs on one box and the workers will live on another. I'd run `cma-server-admin bootstrap` on the server box, so `http://127.0.0.1:8400` seems right for `-base-url`. Is it?*

It isn't, because `-base-url` takes the address where your *workers* reach the server. `http://127.0.0.1:8400` is correct only for workers on the machine that runs the quickstart stack. Workers on another machine need the `https` address of the TLS proxy that you put in front of the server, so pass that.

One consequence affects where you run the command. The admin CLI calls the server at the same address that you give to `-base-url`, so run it on a machine that can reach the proxy's address.